**Asking the agent for long, descriptive phase titles**

Telling a Claude Managed Agents agent (beta) to give each stage of its workflow a full-sentence title works only up to a point. A 90-character title doesn't survive whole, because the server cuts it down to 64 characters. Longer explanatory text has more room, up to 256 characters, before it too is shortened. The same applies to the workflow run itself, the execution of the agent's program. The two fields are `name` for the short text and `description` for the long one.